Claude Opus 5.6 (`claude-opus-5-6`) is offered in Microsoft Foundry under one hosting option only, Hosted on Anthropic, where inference runs on Anthropic infrastructure. The model also has a data retention requirement, which you should check before deploying it. Because it has no Hosted on Azure option, it does not suit projects that need Azure hosting or a US Data Zone deployment. For those, choose a Claude model that is hosted on Azure.